**The shape of a discovery request and its result**

Mei is writing type definitions for a Model Context Protocol (MCP) gateway. She needs to know exactly what goes out and what comes back when a client asks a server to describe itself.

SEP-2575 ("Make MCP Stateless", created 2025-06-18) defines that exchange as the `server/discover` RPC, with these TypeScript schemas:

```ts
export interface DiscoverRequest extends Request {
  method: "server/discover";
  params?: {};
}

export interface DiscoverResult extends Result {
  supportedVersions: string[];
  capabilities: ServerCapabilities;
  serverInfo: Implementation;
  instructions?: string;
}
```

The request's `params` are optional and empty. In the result, `supportedVersions` lists protocol version strings, and the client should choose one of them for subsequent requests. `capabilities` details what the server can do, and `serverInfo` describes the server software. Only `instructions` is optional.

Because the SEP is a Final, historical record that omits later changes, Mei compares her types with the current MCP specification before shipping.